Skills and plugins tailor Claude Cowork to a person's way of working. A person can build skills for recurring processes. Plugins can be installed or customized, and skills can be bundled into plugins. With these in place, Claude knows the person's vocabulary, the steps they follow, and the outputs they expect. A skill should be validated with evals before anyone relies on it.